**`ext-apps` and `ext-auth`: revision rules after SEP-3392**

`ext-apps` and `ext-auth` are the Model Context Protocol (MCP) extension repositories that SEP-3392 (Extension Lifecycle, created 2026-09-25) classified as Stable. From the point the SEP reached Final status, they follow the Stable revision rules, under which an extension is published as revisions keyed to core protocol revisions. Their next revision is therefore keyed to the next core protocol revision. The specifications they had already published keep their content.